# Decision Guide: Finding a Tool in the Grafana MCP Server by Subject

The Grafana MCP Server is a Claude marketplace plugin, an MCP server that supplies Claude with named tools for Grafana. Its listing presents the tools by name, so the subject of a task is the quickest route to the relevant ones.

**Is the task about a dashboard?** Look at `get_dashboard_by_uid` and `get_dashboard_panel_queries`. The first name refers to a dashboard's UID and the second to its panel queries.

**Does it involve a folder or a snapshot?** The name that mentions folders is `create_folder`. Snapshots have a pair of names, `create_snapshot` and `delete_snapshot`.

**Are annotations the subject?** Four tools carry the word. Two begin with `get_`: `get_annotations` and `get_annotation_tags`. The other two are `create_annotation` and `delete_annotation`.

**Does it concern logs, traces or requests?** Four names apply here:

- `analyze_loki_labels`, whose name refers to Loki labels
- `find_error_pattern_logs`, whose name refers to error patterns in logs
- `diff_tempo_traces`, whose name refers to Tempo traces
- `find_slow_requests`, whose name refers to slow requests

**Is it a deeplink or an assertion?** The tool list also holds `generate_deeplink` and `get_assertions`, which sit outside the groups above. Because `get_assertions` and `get_annotations` look alike, check the spelling: only the second is an annotation tool.